# Questions and Answers for Reviewing a Zoom Meeting SDK App on Windows

These answers follow the troubleshooting checklist in the Zoom plugin from Anthropic's knowledge-work-plugins repository.

**How can mistakes in event listener signatures be caught?**
Use the C++ `override` keyword on methods that implement the SDK's event interfaces, since it catches signature mismatches. The checklist also asks that each signature be verified against the SDK headers for an exact match.

**Where does `sdk.dll` belong?**
It must sit beside the executable or be in PATH. Copying `SDK\x64\bin\sdk.dll` to the output directory is the listed fix. The project's architecture also has to match the SDK's, with both on x64.

**How can a missing Windows message loop be confirmed?**
When the authentication callback `onAuthenticationReturn()` never fires, add this test loop, which processes pending Windows messages and sleeps 100 milliseconds per pass:

```cpp
while (!g_authenticated) {
    MSG msg;
    while (PeekMessage(&msg, NULL, 0, 0, PM_REMOVE)) {
        TranslateMessage(&msg);
        DispatchMessage(&msg);
    }
    std::this_thread::sleep_for(std::chrono::milliseconds(100));
}
```

A callback that starts firing afterward confirms that the message loop was the issue.

**What goes into the JWT?**
The JWT is the JSON Web Token used for authentication. The plugin's Node.js example builds it with `jwt.sign()` from the `jsonwebtoken` package and signs it with the SDK secret. Its payload has four fields: `appKey` carries the SDK key, `iat` is the current Unix time in seconds, and `exp` and `tokenExp` are each the current time plus 7200 seconds (2 hours).